At a screenplay-feedback company, a reviewer uploads a corrected answer over an earlier one, then asks whether the first draft is gone and how long the rest of the folder will last.

In the Amazon S3 Case bucket for Enterprise Frontier Safeguards (beta) on Claude Platform, Safety Cases, Safety Notices (Anthropic's messages about cases) and response files expire after 2,555 days, about 7 years, by default. After one of these files expires, is replaced or is deleted, it stays as a noncurrent version for up to that number of days, which covers the first draft. To keep them longer, set `ReviewExpiryDays` (CloudFormation) or `review_expiry_days` (Terraform) when deploying the setup file.

Transcripts, the message copies under `transcripts/flagged/`, are far shorter-lived. They expire after up to 30 days, so any that the reviewer needs later must be copied to other storage.